**Q: I have a PDF whose form fields are fillable. What order of steps does the anthropics/skills pdf skill lay out for Claude?**

The skill's FORMS.md gives Claude four steps for a PDF with fillable form fields:

1. Run `extract_form_field_info.py` to get a JSON list of the fields.
2. Run `convert_pdf_to_images.py` to turn the pages into PNGs, then analyze the images to work out the purpose of each field.
3. Write a `field_values.json` file holding the value to enter for each field.
4. Run `fill_fillable_fields.py` to produce the filled-in PDF.

The three scripts are called with a `scripts/` path from the directory that contains FORMS.md, and the skill requires the steps to be done in order.